**Q: My employer has rights to IP that I create. Does that shut me out of contributing to Claude for Legal?**

Not by itself. Section 4, Legal Entitlement, of the Claude for Legal Individual Contributor License Agreement v2.2 has you represent that you are legally entitled to grant the license. Where an employer has rights to intellectual property you create that includes your Contributions, you represent that one of three things is true. You have received permission to make Contributions on the employer's behalf, or the employer has waived such rights for your Contributions to Anthropic, PBC, or the employer has executed a separate Corporate CLA (Contributor License Agreement) with Anthropic.